Node.js does not have to be set up by hand before adding the Claude Code CLI to a devcontainer through a Dev Container Feature. The `claude-code` feature in anthropics/devcontainer-features handles it, as that repository's README states under Requirements: "The feature automatically depends on Node.js and will install it if not already present."